Dozens of applications already feed one shared telemetry collector at a university's IT department. After Cowork's events are added, an administrator needs to pull them out of the stream and see which app releases staff are running. Her first idea is to match on individual event names one by one.

A simpler filter exists. Every OpenTelemetry event that Cowork exports carries resource attributes, which describe where the event came from. `service.name` is set to `cowork` on all events, so filtering on that value isolates Cowork's traffic:

```
service.name = cowork
```

`service.version` holds the Claude app version, so grouping by it shows which versions produced the events. Cowork monitoring is available on Team and Enterprise plans, and for sessions that run on a user's computer it requires Claude desktop app version 1.1.4173 or later.